Before he blocks time on his calendar for setup, David, an in-house M&A counsel, wants to know what he will be asked first and which documents to have ready.

The corporate-legal plugin in Anthropic's claude-for-legal GitHub repository lays out the order in its cold-start-interview skill. Part 0 comes first and covers the user's role and integrations. The modules, which are the practice areas that apply to the user, follow.

The skill uses two seed documents, meaning samples of the user's own work: a diligence request list and one prior issues memo. Its next step tells Claude to extract four things: categories, thresholds, memo format and AI tool config.

David should therefore find his team's diligence request list and a single issues memo from an earlier deal, then run `/corporate-legal:cold-start-interview`.